**I've verified that our two requests are identical up to the thinking block, and it was still dropped. What am I missing?**

Possibly nothing. Claude API preserved thinking drops a replayed thinking block or returns a 400 when the history before it changed, and the diagnosis normally names a pattern for the edit. Confirm three things: the diagnosis carries no pattern, the diff between the two requests shows no change, and the digests match.

If all three hold, your harness is not the cause. Send the request id to Anthropic. One other case also has no pattern: after a switch to a model that cannot read the earlier thinking, blocks are dropped as `model_binding_mismatch`, which comes from routing.